The utility patent workflow in the infringement-triage skill, from the ip-legal plugin in Anthropic's claude-for-legal repository, assumes that the asserted patent is a utility patent. In practice that means its number carries no `D`, `RE` or `PP` prefix, which mark design, reissue and plant patents respectively. If the D-number branch for design patents applies, the skill tells Claude to stop before entering the utility workflow.